**Hostname and key checks for an MCP tunnel server certificate**

The hostname check and the key check are two OpenSSL 3 commands for a server certificate you issued for a Claude Enterprise MCP tunnel. The first lists the `subjectAltName` extension of `tls.crt`, which must show each route's hostname, or the wildcard for your tunnel domain, as a `DNS:` entry. The second compares the public keys from `tls.crt` and `tls.key`, and must print `key matches` with no passphrase prompt.

```bash
openssl x509 -in tls.crt -noout -ext subjectAltName
[ "$(openssl x509 -in tls.crt -noout -pubkey)" = "$(openssl pkey -in tls.key -pubout)" ] && echo "key matches"
```